Every Monday, the engineering manager of a recipe app copies names out of the Claude Console into a spreadsheet to see who is on the team and what each person can do. She would like a script to produce that roster.

Listing organization members is part of the Claude Admin API. In the Python SDK, `client.organization.users.list(limit=10)` returns an iterable result, and each user carries an `id`, an `email`, and a `role`, which are the spreadsheet's three columns. In a Claude Console organization, the role is one of `user`, `claude_code_user`, `developer`, `billing`, or `admin`. The default client reads an Admin API key from `ANTHROPIC_API_KEY` or an access token from `ANTHROPIC_AUTH_TOKEN`.

```python
import anthropic

client = anthropic.Anthropic()

users = client.organization.users.list(limit=10)

for user in users:
    print(f"{user.id}: {user.email} ({user.role})")
```